Keys sent to a local port can be read by whichever program is listening on it. For that reason, forwarding a self-hosted Claude Managed Agents server from Kubernetes should fail when port 8400 is taken. Treat such a failure as a stop: release the port and start the forward again first. Afterward, clients use the address `127.0.0.1` and avoid `localhost`. The flag that produces the failure is `--address 127.0.0.1`, shown here with a new install's Service name: `kubectl -n cma-server port-forward --address 127.0.0.1 svc/cma-server 8400:8400`.